**If I send several filters to the plugin list, do I get everything that matches any of them? I want member-built plugins plus one team marketplace in a single call.**

Filters on `GET /v1/organizations/plugins` in the Claude Enterprise Plugins API combine with AND, so each added filter narrows the result. For a union like yours, make two calls and merge them by `id`: one with `owner_type` set to `user`, and one with the team's `marketplace_id`. With no filters, the list spans the organization's marketplaces and members' personal marketplaces, ordered by `created_at` descending. The available filters are `owner_type` (`organization` or `user`), `owner_user_id`, `marketplace_id`, and four RFC 3339 timestamp bounds: `created_at[gte]`, `created_at[gt]`, `created_at[lte]` and `created_at[lt]`. The call requires the `read:plugins` scope.